**The `/kb-article` skill: purpose and shape**

A knowledge base (KB) article lets customers solve a problem on their own. The customer-support plugin in Anthropic's GitHub repository anthropics/knowledge-work-plugins includes a skill, `/kb-article`, that has Claude write such articles. It takes a resolved support issue, a common question or a documented workaround and drafts a publish-ready article, with the content structured for searchability and self-service.

The skill names four occasions for its use: a ticket resolution is worth documenting for self-service, the same question keeps coming up, a workaround needs to be published, or a known issue should be communicated to customers.

Invocation takes a single argument, which may be a resolved issue, a ticket reference or a description of a topic:

```
/kb-article <resolved issue, ticket reference, or topic description>
```

A recurring question, for instance, would be passed like this:

```
/kb-article Common question: how to set up webhook notifications
```

Four steps follow. The skill directs Claude first to understand the material it was given, second to draft the article, third to generate the article together with its metadata, and last to offer next steps.

Search shapes the drafting step. The skill's position is that articles are useless if customers can't find them, so it says to optimize every article for search. The practices it applies while drafting are a title in customer language, an opening sentence in plain language, exact error messages and common synonyms.